The maintainers of an open-source networking library want their review tool to list everything suspicious in a patch, since they would rather dismiss a weak comment than miss a defect. The tool uses Claude Opus 4.8, which might investigate thoroughly and still withhold findings when its prompt asks for restraint. The fix is to ask for coverage directly. Anthropic recommends this language:

```text
Report every issue you find, including ones you are uncertain about or consider low-severity. Do not filter for importance or confidence at this stage - a separate verification step will do that.
```

The first sentence brings doubtful and minor issues into scope by name. The second removes the job of filtering from the finding step, so Claude Opus 4.8 is no longer asked to decide which bugs deserve a mention.